**Does flipping on Limit by role shrink coverage right away?**

*I'd like to look at the options without accidentally exempting anyone.*

Turning it on exempts nobody. In Inference hooks for Claude Enterprise, **Limit by role** is the single switch for the whole **Who is inspected** section. Once it's on, **Inspect** begins at **Everyone except excluded roles**, and the exclusion list is empty by default. With no roles excluded, every governed request is inspected. Coverage narrows only if you exclude roles or change **Inspect** to **Only selected roles**.

Turning the switch off has a larger effect. After you confirm, every excluded role is removed and **Only selected roles** is turned off, which returns the organization to inspecting everyone.